**Q: If a machine goes down this afternoon, is there a way to have the diagnosis show up in tomorrow's production report?**

A: The Claude for Manufacturing plugin has a skill for that sequence, called breakdown-to-next-report. It runs the chain that starts with a machine going down and ends with the diagnosis landing in the next day's production report. Along the way it reads inputs that include the sensor window and the maintenance history with its free-text close-out notes. The plugin also has separate skills for each end of that chain: breakdown-diagnosis for the failure itself and daily-production-report for the morning report.